**Where's the template option for changing the encryption key?**

*I've been through Anthropic's CloudFormation template for Enterprise Frontier Safeguards (beta) customer-owned storage on Amazon S3, and I can't find how to move the roles to a different KMS key. Maybe the Terraform version has it?*

Neither file has a supported way to do it. The CloudFormation template and the Terraform file both set the IAM roles up for one key. The procedure for using another key on an S3 bucket applies to IAM roles that you created with your own tooling. Changing the bucket's default key on its own causes trouble as well: if it changes after activation and no workspace uses the bucket yet, Anthropic checks the bucket again at attach time and refuses the attach.